Resumable Messages, which continues a stopped Claude turn with a resumption token, is offered in beta on the Claude API, Claude Platform on AWS, Microsoft Foundry, Amazon Bedrock, Amazon Bedrock (`bedrock-runtime`), and both the Anthropic managed and Google managed forms of Claude Models on Google Cloud. Neither Amazon Bedrock offering has it in AWS GovCloud. A request on a cloud platform still sends the beta header `resumption-2026-10-08`, and its token counts toward that platform's request size limit.